To save time, an engineer at an airline wants to trial a crew-scheduling helper in one Claude Console organization, using the production storage bucket. His plan is to hand that same bucket to a different organization once the trial ends.

That plan conflicts with how customer-owned storage works in Enterprise Frontier Safeguards (EFS), a beta on Claude Platform. Customer-owned storage is an Amazon S3 or Google Cloud Storage bucket that the company supplies. As soon as a workspace uses the bucket, it becomes tied to that workspace's organization, and the tie should be regarded as permanent.

The time to decide which organization a bucket belongs with is before saving the workspace's storage selection on the Data retention page. He should pick only a bucket that he is prepared to leave with the trial organization.